A shopper writes to a store's chatbot about a billing problem and receives a link to an article that does not match his case. Ashwin Sreenivas, CTO and co-founder of Decagon, described this frustration as the reason for his company's approach. Decagon is a customer support platform that uses Claude to create AI agents.

Sreenivas said, "Most automated solutions either point you to a generic help article or give you a list of steps to follow." He added that even recent AI-powered tools feel impersonal and put the burden on the customer to do all the work. Decagon, he said, saw an opportunity to create something that acts like a skilled support agent, one that understands the customer's specific situation and takes care of everything for them.